**Paid Claude account showing as free**

A paid Claude account that shows as free has two causes worth checking. This applies to Pro, Max, and Ultra plans purchased on the web.

1. You logged in with a different email. Try signing in with any alternative emails you may have used to create the paid account.
2. Your payment method failed and the account was downgraded. Go to Settings > Billing to confirm your recent payment status, and update the payment method or billing details if needed.